From creation to removal, a session on Claude Platform on AWS passes through routes guarded by different IAM actions. Starting one with `POST /v1/sessions` requires `CreateSession`. Finding it in the list from `GET /v1/sessions` requires `ListSessions`, reading it requires `GetSession`, and modifying it requires `UpdateSession`. Afterwards, `POST /v1/sessions/{id}/archive` archives it under `ArchiveSession`, while `DELETE /v1/sessions/{id}` removes it under `DeleteSession`.